**Alert for a control marked Failed in Security posture?**

*What status value do I match, and what's the query?*

Match `control_failed`, the value recorded when someone attests to a security control as Failed. Over Compliance API Activity Feed activities stored in your SIEM, the sample rule is:

```sql
type == "org_security_control_attestation_updated"
AND status == "control_failed"
AND actor.type != "system_actor"
```

The alert exists so that someone follows up on the control. Excluding `system_actor` matters because an automatic change, such as an attestation ending, carries the same status although nobody attested to anything. The query is not tied to a query language, so adapt the syntax, and add a range covering activities stored since the last completed run.